**Claude Design, Claude Slides and Claude Docs compared**

Anthropic's beta update of September 16, 2026 covered three Claude tools, one for each kind of output: designs, presentations and documents. The update says something different about each one.

| Tool | What it produces | What the update says it offers |
|---|---|---|
| Claude Design | A design | It now works inside your conversations |
| Claude Slides | A presentation | A slide template to start from instead of a blank page |
| Claude Docs | A document | Writing with Claude and your team, and keeping the document up to date as it changes |

For Claude Design, the news concerns location. The tool became usable within a conversation with Claude. In the example Anthropic showed, a chat requests a holiday window sign, and the Claude Design file appears on a canvas next to that chat.

For Claude Slides, the point is how the work begins. A person who needs a presentation can open with a slide template and does not have to face an empty page first.

For Claude Docs, the description turns on who writes and what happens afterward. The authors are the user, Claude and the user's team, and the document can be kept current as it changes. Of the three descriptions, the one for Claude Docs is the only one that mentions a team.